**Worked example: a feature that reads a file and starts a process**

Suppose a contributor to the anthropic-sdk-typescript repository is writing a feature that has to read a local file and start a process. The repository's CLAUDE.md settles each choice along the way.

The contributor first considers a third-party package for the job. The guide says to use a platform API in place of a new runtime dependency. A package imported only for types would be acceptable as a normal dependency. Security floors are a separate matter and go under `pnpm.overrides`, scoped to a major version as `"pkg@N": "^N.x.y"`.

Next comes file access. Importing `fs` is out, and eslint enforces that through a rule in `eslint.config.mjs` listing the files that still use it. The route is `src/internal/secure-fs/node.ts`. Starting and signaling the process goes through `src/internal/secure-process/node.ts`, not `child_process` or `process.kill`. The contributor also weighs the warning that a `*Sync` call blocks the caller's event loop.

Placement matters because the SDK runs in browsers as well as on Node, Deno, Bun, and edge runtimes. A lazy `import('./relative/path')` gives no protection, since bundlers follow every statically resolvable import and a `node:` builtin in the chunk fails a browser build. Code referencing a builtin belongs in a module named `node.ts` that the package.json `browser` field swaps for a shim. Only `import type` is fine anywhere, as types are erased.

The best design has the user import the Node-only module and pass it in, because SDK-internal code doesn't import such modules statically or dynamically. If an internal reference is unavoidable, the contributor uses a lazy import through `src/internal/node.ts` and adds a `<name>.browser.ts` shim to the `browser` field, with the same exports throwing when used.